**Debugging my first Claude Managed Agents run from Go. What should I print so I can go and inspect it in the browser?**

Print the session's ID and status, then build the trace link from the ID. The object returned by `client.Beta.Sessions.New` has both `ID` and `Status` fields:

```go
fmt.Printf("Session ID: %s, status: %s\n", session.ID, session.Status)
fmt.Printf("Trace: https://platform.claude.com/workspaces/default/agents/sessions/%s\n", session.ID)
```

Check the `default` segment before relying on that link. It is correct only when the API key that created the session belongs to the Default workspace. For a key from any other workspace, put that workspace's ID where `default` appears and keep the rest of the path, including the session ID at the end, unchanged.